Where Memory appears in Claude's settings shows which version an account has. Settings > Memory indicates the new memory experience. Memory listed inside Settings > Capabilities indicates the older version, which works for chats on the web, Claude Desktop and Claude Mobile but currently not for Cowork. Only a small number of Team and Enterprise organizations remain on it, and it is called legacy memory from chats.